**So Postman basically added an AI helper to each separate feature, one for tests, one for docs, and so on?**

That is the approach Postman set out to avoid. According to Anthropic's case study, Postman wanted to tackle manual API work "not by bolting AI onto individual tasks" but by building an AI-native experience that has full context of a developer's workflow and can act across the entire Postman platform. The case study places this work against a shift in who uses APIs: AI agents are becoming primary consumers of APIs alongside human developers. The product that carries out this approach is Agent Mode, Postman's AI assistant for automating API workflows, which Claude models power.